**What a Go codebase must drop before adopting the new SDK release**

Teams that call Claude from Go have one toolchain change and one code cleanup specific to their language when they upgrade to the SDK release for Claude API version `2026-10-21`. The toolchain has to be at version 1.25 or newer. The cleanup concerns code that imports the SDK's `bedrock` or `vertex` package: references to `bedrock.DefaultVersion` and `vertex.DefaultVersion` must go, since the release removed both.